**Q: First time launching the Claude add-in in our tenant: the automatic sign-in failed, then a popup appeared and logging in there worked fine. Did we misconfigure single sign-on?**

That sequence alone doesn't point to a misconfiguration. The debug command in Anthropic's claude-for-msft-365-install plugin lists silent SSO failing, followed by a working interactive popup, as expected on first run, before a service principal exists in the tenant. Once admin consent is granted to the Claude app, the silent path succeeds. The plugin's `:consent` command generates the consent URL for a Global Admin to approve.